A temperature reading always has a number and sometimes has a note. In the Claude Ruby SDK, that shape can be given to structured outputs (Claude's schema-conforming responses) as a class rather than as hand-written JSON Schema:

```ruby
class Reading < Anthropic::BaseModel
  required :celsius, Float
  optional :note, String
end
```

The mandatory field is declared with `required`, and the other one with `optional`. The parent class that the schema definition inherits from is `Anthropic::BaseModel`, and a finished model of this kind is what `output_config: { format: ... }` receives.